**I'm building an install link for the Claude Code extension in VS Code. Could I leave the plugin out and pass only the marketplace? And if not, what exactly goes in that field?**

You can't leave it out. In the Claude Code VS Code extension's `install-plugin` URL, the `plugin` query parameter is required. Its value is the plugin's name as its marketplace lists it, so copy the name from the marketplace listing.

The optional parameter is the other one: `marketplace` defaults to `anthropics/claude-plugins-official` when omitted. Here `code-review` is the `plugin` value:

```text
vscode://anthropic.claude-code/install-plugin?plugin=code-review&marketplace=anthropics/claude-plugins-official
```

Opening that link brings up the plugins dialog on the scope choice for `code-review`.